**Case study: Claude Platform CMEK in a Standard-tier Azure vault**

Tomás is setting up a first customer-managed encryption key (CMEK) for his company's Claude Platform organization. He has two Standard Azure Key Vaults available, one of them in `eastus2`. He picks that one, because `eastus2` and `northcentralus` give the lowest latency.

Running `az keyvault show --name <your-vault-name>` with a `--query` over the vault's properties, he finds `enableRbacAuthorization` at `true`, as required, and `enablePurgeProtection` at `null`. Purge protection must be `true`, so he turns it on, aware that it can't be switched off again. He copies `vaultUri` and `tenantId`.

Anthropic strongly recommends 256-bit AES for new keys, but AES needs a Premium vault. Tomás stays on Standard and swaps `--kty oct-HSM --size 256` for the option that any vault accepts:

```bash
az keyvault key create \
  --vault-name <your-vault-name> \
  --name <your-key-name> \
  --kty RSA --size 3072 \
  --ops wrapKey unwrapKey \
  --tags anthropic-org-<ORGANIZATION_UUID>=true
```

The placeholder in the tag is his Anthropic organization ID in lowercase. The hardware-protected alternative, `--kty RSA-HSM --size 3072`, would have required Premium too.

His runbook records a constraint: once this RSA key is in use for CMEK, nobody adds an AES version to it, as moving an existing key to AES isn't currently supported.

Last comes the workspace. Claude Platform needs one that retains data, and Tomás uses a new one because existing data stays under Anthropic's key. Had he been on Claude Enterprise, his prerequisite would have been knowing which features turn off or change under CMEK.